**Which files do I need for the data-merging lesson in AI Fluency for Scientists?**

That is lesson 34 of the Claude Academy beta course, "Push the data capabilities: bring your data together," which takes 3 minutes. It uses two open datasets about human hemoglobin. From the Protein Data Bank you download the 3D structure, atom positions measured by X-ray crystallography, which is mostly coordinates. From UniProt you download curated notes on variants of the beta chain, summarized from published papers and mostly text. If either opens as text in your browser, save the page as a file. Then attach both to your course chat in Claude.